**Managed Agents resources in the Anthropic Terraform provider**

The Anthropic Terraform provider's Managed Agents resources set up Claude Managed Agents in the workspace that the provider acts in. They include these types:

- `anthropic_beta_agent`
- `anthropic_beta_environment`
- `anthropic_beta_vault`
- `anthropic_beta_vault_credential`
- `anthropic_skill`
- `anthropic_beta_memory_store`
- `anthropic_beta_memory`
- `anthropic_beta_deployment`

You create each of these objects once, and it lasts across sessions. The types with `beta_` in their names call a beta API.